`content_block_delta` and `message_delta` supply the text and the stop reason in a Python SDK stream with server-side fallback, the Claude API beta (header `server-side-fallback-2026-07-01`) that retries refused requests on another model. A `content_block_delta` whose `event.delta.type` is `text_delta` carries text to print in `delta.text`. The `message_delta` event exposes `event.delta.stop_reason`, and it is also the place to report `model`, a variable tracked from `message_start` and each `fallback` block.

```python
for event in stream:
    match event.type:
        case "content_block_delta":
            delta = event.delta
            if delta.type == "text_delta":
                print(delta.text, end="", flush=True)
        case "message_delta":
            print(f"\n{model} {event.delta.stop_reason}")
```